After the wait for Anthropic's approval of a user profile, the next task in Enterprise Frontier Safeguards (EFS) onboarding depends on who holds the customer's key and bucket. Where the customer holds their own key and bucket, the platform has one particular thing to do next, which is to set up the customer's bucket and key.